Before approving a rollout, a pricing analyst at an outdoor gear store asks where the back-office assistant gets its numbers when someone requests a new price on a tent. She does not want a figure offered before the assistant has checked what the item costs and how far it may move.

In Anthropic's anthropics/commerce-agents repository, the merchant agent's pricing-promotions skill tells Claude to read `get_pricing_context` for each listing first. That tool returns the current price, the cost and `margin_pct`, the allowed range, the two caps, and `demand_signal`. The two caps are `max_price_delta_pct` for permanent moves and `max_promotion_discount_pct` for a promotion's depth. Because the instruction applies to each listing, a request that covers three tents means reading the pricing context of all three before proposing anything.